**Singleton → Delegate → Subscribe**

Singleton → Delegate → Subscribe is the universal 3-step architecture pattern taught by the `video-sdk/windows` skill in the partner-built Zoom plugin (anthropics/knowledge-work-plugins). It applies to the Zoom Video SDK for Windows and runs in this order: first get the singleton, then implement the delegate (the SDK's callback methods are its delegate methods), and finally subscribe and use. The skill presents this as its key insight, stating: "Once you learn the 3-step pattern, you can implement ANY feature". The pattern is explained in `concepts/sdk-architecture-pattern.md`.